**`between_tools` on Claude Sonnet 5.5**

`thinking: {"type": "between_tools"}` is the Claude API setting that turns off up-front thinking on Claude Sonnet 5.5. With it, Claude Sonnet 5.5 does not think before responding, and the short updates that it writes between tool calls are returned as thinking blocks. The setting must be paired with effort `high` or below:

```json
{
  "thinking": {"type": "between_tools"},
  "output_config": {"effort": "high"}
}
```

Claude Sonnet 5.5 rejects `{"type": "disabled"}`, and its error message points to `between_tools`.